**Upgrade checklist: the self-hosted runner in Claude Code 2.1.348**

Anthropic's changelog marks four self-hosted runner changes in Claude Code 2.1.348 as breaking. Three of them concern git reads that happen without workspace trust. Work through these steps before moving a runner to this version.

1. **Review your use of `--nested-model-access`.** The flag works as it did in 2.1.346. Under server-managed settings, or under Anthropic-managed git, there is no nested model access.

2. **Find repositories that depend on git filters.** Reads without workspace trust skip most of a clone's filters, although plain Git LFS is not skipped. As a result, diffs can fail or can show edits that are false.

3. **Check partial clones.** They may need a full fetch.

4. **Look for symlinks inside `.git`.** The same reads fail when `.git/index` or a `.git/objects` entry is symlinked.

5. **Expect permission questions.** These reads ask first in three cases: for `git ls-remote`, after a prefix like `timeout`, and on Windows.

6. **Update your own `git` wrapper, if you have one.** For these reads the wrapper must allow `--exec-path`, `rev-parse` and `config`. It must also pass on `PATH` and the `GIT_*` variables.

7. **Watch the new metrics.** This item is an addition and not a breaking change. The orchestrator gained metrics that show when every `spawn-runner` hook slot is busy, along with failures that could not be reported to Anthropic.